Qodo's focus going forward, Product Manager Avishay Bikowsky said in Anthropic's customer story, was to ensure code quality "not just in newly generated code, but across the entire codebase, including legacy and existing systems." The company, which already used Claude for code review and testing, saw future opportunities to apply it in three areas: continuous validation of architectural patterns, automated refactoring at scale, and proactive detection of quality risks before they reach production.